The "Anthropic API fundamentals" course in the anthropics/courses GitHub repository has six notebook tutorials. Its README lists them in this order:

1. Getting an API key and making simple requests
2. Working with the messages format
3. Comparing capabilities and performance of the Claude model family
4. Understanding model parameters
5. Working with streaming responses
6. Vision prompting

Together these notebooks cover essentials of working with Claude models and the Anthropic SDK.